An engineering manager opens the team's telemetry dashboard and finds one developer's Claude Code activity missing for the whole day. The developer recalls a single notification in the terminal, which never came back:

```text
otelHeadersHelper failed; telemetry is not being exported. See /status: exited 1: token service unreachable
```

`otelHeadersHelper` is the script that supplies headers for Claude Code's OpenTelemetry export. Claude Code shows this warning when the script fails or prints output that doesn't meet the script requirements. It appears as a notification in the terminal interface only once per interactive session, so later silence doesn't mean the script recovered.

While the script keeps failing, exports fail and the telemetry backend receives nothing from that session. The text after `See /status:` says what failed, here an exit code followed by the script's error output.